**Incident review: a fallback path that rewrote a tool description**

This hypothetical case involves a support agent on Claude Fable 5.1 that replays `thinking` blocks to the Claude API with `prefix_mismatch_behavior` set to `"drop_block"`. When the primary model is unavailable, the harness falls back to an older model that cannot read Claude Fable 5.1's blocks. The fallback code also shortens one tool's description, and the shorter text stays in use afterward.

**Turn 6 (fallback).** The response lists only `model_binding_mismatch`. The API first checks whether the current model can read each block, and blocks that fail are dropped before their preceding history is examined. The same would hold in `"error"` mode: a downgrade combined with an edit reports just the model mismatch.

**Turn 7 (Claude Fable 5.1 again).** The model can read its earlier blocks, so the *prefix check*, which verifies that earlier content is unchanged, now runs. The result is a `prefix_binding_mismatch` drop with `pattern=tool_schema_changed`. In `"error"` mode this turn would have returned a 400.

**What slowed the diagnosis.** The monitoring sampled only switch turns, so it attributed every loss to routing. The pattern name also led engineers to compare `input_schema` values, which were identical. The API uses `tool_schema_changed` for a description edit as well as a schema edit.

**Actions.**
- Fix each tool's name, description and `input_schema` when the conversation starts and keep that text until it ends.
- When the available tools must change, add or withdraw them by reference and leave the definitions alone.
- Scan and measure each turn of mixed-model conversations, including those after a switch.